A `200` response holding a token prefixed `sk-ant-oat01-` is the sign that an Azure Kubernetes Service (AKS) workload can authenticate to the Claude API. The token arrives in the `access_token` field, and `expires_in` gives its lifetime in seconds. You get this confirmation by running the token exchange from within a labeled pod, which sends its Microsoft Entra-issued token to Anthropic. That check, made against `POST /v1/oauth/token`, is how you verify Workload Identity Federation when it uses Entra Workload Identity on AKS.